Settings for one named tool and a baseline for a whole server are written in different places when a Claude Messages API request uses the beta MCP connector. Both sit in the MCPToolset, the entry in `tools` that configures a Model Context Protocol (MCP) server. A per-tool setting uses the tool's name as a key in an object, not as an item in an array:

```json
"configs": {
  "tool2": {"enabled": true}
}
```

That object is `configs`. The server-wide baseline, for example `{"enabled": false}`, goes in `default_config`.